**Q: I'm new to Python. How do I get my Claude API key into a script on my own computer without typing it into the code?**

Use a `.env` file with the python-dotenv package. Create `.env` in your project directory and put the key in it:

```
ANTHROPIC_API_KEY=your-api-key-here
```

Add `.env` to `.gitignore` so that git doesn't publish it. Next, install the package:

```
pip install python-dotenv
```

Then load the key in your Python script:

```python
from dotenv import load_dotenv
import os

load_dotenv()
my_api_key = os.getenv("ANTHROPIC_API_KEY")
```

After this runs, `my_api_key` holds your Claude API key. The approach suits local work; when you deploy to a cloud environment, prefer encrypted secret storage over dotenv files.